**Q: What's the `_ga` version of the blanket capability mode on an Anthropic role, and is its list of features fixed?**

`capability_access_all_ga` is one of two blanket capability-access modes that can appear as the `action` of an `organization` grant in the `anthropic_rbac_role_permissions` data source of the Anthropic Terraform provider (public beta). The provider's documentation defines it relative to `capability_access_all`, which grants every product-feature entitlement except `inference_hooks_inspection`. The `_ga` mode grants the subset of those entitlements that are for stable features.

That subset is taken as it stands at permission-check time, so what counts is which features are in the stable subset when the check happens. Like `capability_access_all`, the `_ga` mode does not grant model-access entitlements.